**Q: How many classic Zoom scopes deal with call logs? Names, please.**

A: Five, according to the classic OAuth scopes reference in the Zoom plugin's oauth skill (`anthropics/knowledge-work-plugins`):

- `phone_call_log:master`: view and manage all subaccounts' call logs.
- `phone_call_log:read`: view your call history information.
- `phone_call_log:read:admin`: view all users' call history information.
- `phone_call_log:write`: view and manage your call log information.
- `phone_call_log:write:admin`: view and manage all users' call log information.

In this family, the plain `read` and `write` scopes concern the user's own calls, the two scopes ending in `:admin` concern all users, and the `master` scope concerns subaccounts. Each of the five has its own list of associated APIs in the reference.